**Q: I build the request JSON by hand for the Claude API and keep getting 400s. What mistakes in the body typically trigger that?**

A 400 carries the error type `invalid_request_error`, and four problems in the body are common causes:

1. The JSON itself is malformed.
2. A required parameter is missing. The required ones are `model`, `max_tokens` and `messages`.
3. A parameter has the wrong type, such as a string where an integer is expected.
4. The `messages` array is empty.

Read the `message` field inside the response's `error` object to narrow it down. Leaving out `max_tokens`, for example, yields `max_tokens: Field required`. With hand-built JSON, check for quotes around a number that should be an integer. A 400 is not retryable, so correct the body before sending again.